When a custom Zoom meeting interface in a web app fails, five causes are commonly behind it. The app may lack SharedArrayBuffer headers while expecting higher-end meeting features, or it may not meet OBF/ZAK requirements for a meeting outside the app account. It may send the password under the wrong field name, have no backend endpoint for signatures, or be built on Video SDK when Meeting SDK Component View was the right choice. This list of common failure points comes from the Zoom plugin's `zoom-meeting-sdk-web` skill.